**Q: We already export OpenTelemetry data. I assume we'd have to shut that off, or stand up new infrastructure, before using Claude's Compliance API for Cowork and Claude Code sessions?**

Neither step is needed. Anthropic said in its August 11, 2026 announcement that organizations already exporting OpenTelemetry data can keep that export running. The Compliance API, which lets security and compliance teams retrieve Claude session content and metadata, can work alongside the OpenTelemetry export, and it requires no infrastructure on your side. The transcripts that its session endpoints return for Claude Cowork and Claude Code are server-hosted, with prompts, responses, and tool activity consolidated into a single record per session.